The `name` parameter labels a Managed Agents memory store, a container for agent memories, created through the Claude API beta on Amazon Bedrock. It is a string of 1 to 255 characters and may not contain control characters. Uniqueness isn't required, so two stores can share a name. In sessions that attach the store, the agent is shown this name.

```json
{
  "name": "User Preferences"
}
```